A student writing a study tool for her biology course asks Claude which of twenty lecture notes match a question. Her prompt says nothing about format, and her script struggles to pull the chosen notes out of a free-form reply.

The reranking prompt in the Claude Cookbook guide "Retrieval augmented generation" (July 2, 2024) fixes the reply format. Reranking means Claude reorders search results by relevance. Each document carries an index number in square brackets, and the prompt tells Claude to select only the k most relevant ones. It then asks for nothing but their indices, most relevant first, separated by commas and enclosed in `<relevant_indices>` XML tags. A shortened Python version:

```python
prompt = f"""
Query: {query}
<documents>
{joined_summaries}
</documents>
Output only the indices of {k} most relevant documents in order of relevance, separated by commas, enclosed in XML tags here:
<relevant_indices>put the numbers of your indices here, separated by commas</relevant_indices>
"""
```

Here `joined_summaries` holds the numbered document summaries. The guide sends its prompt to `claude-haiku-5-5`.